**Q: This is our first time rolling out Claude in Office against our own cloud, and I'm a little nervous about sending it to the whole company. If I begin small, will I have to redeploy to add people afterward?**

No redeploy is needed. The user assignment for the Claude Office add-in can be changed later in place. Starting small is what the claude-for-msft-365-install setup wizard recommends for a first deployment: on the Users screen of the Microsoft 365 Admin Center, choose **Just me** or a pilot group, confirm that the add-in works, and then widen the assignment to more people.